Graduate students upload whole dissertations, often well over 20k tokens, to a literature review helper running on the Claude API. Asked about methodology, the helper sometimes describes a sample size or procedure that differs from what the author wrote.

For tasks on long documents (more than 20k tokens), direct-quote grounding fits. The prompt has Claude extract word-for-word quotes first and perform the task afterward. That order grounds the response in the actual text and reduces hallucinations, meaning statements that are false or inconsistent with the supplied context.

```text
<documents>
{{DOCUMENTS}}
</documents>

1. Extract word-for-word quotes that describe the study's methodology.
2. Using those quotes, summarize the methods and the sample.
```

A student can match the summary against the extracted passages. Quote grounding lowers the error rate without bringing it to zero, so key figures still get validated.